**Standard URI schemes for MCP resources**

`https://`, `file://` and `git://` are the standard URI schemes that the Model Context Protocol (MCP) specification, version 2026-07-28, defines for resources. A resource is data that a server shares to give a language model context, such as a file or a database schema, and a URI uniquely identifies each one. These three schemes cover web-available content, filesystem-like content and Git version control integration, respectively. The list is not exhaustive, so an implementation is always free to adopt additional, custom schemes, provided that they conform to RFC 3986.